After a cleanup of unused resources, a library system's weekly reading-list agent stopped producing anything. The developer needs three answers: which launch failed, why, and which agent version was involved.

One object in Claude Managed Agents (beta header `managed-agents-2026-04-01`) holds all three. A scheduled deployment records each trigger attempt as a deployment run, and a failed one looks like this:

```json
{
  "type": "deployment_run",
  "id": "drun_01abc124",
  "deployment_id": "depl_01xyz",
  "trigger_context": { "type": "schedule", "scheduled_at": "2026-05-09T00:00:00Z" },
  "session_id": null,
  "error": { "type": "environment_archived_error", "message": "environment `env_01abc` is archived" },
  "agent": { "type": "agent", "id": "agent_01ghi789", "version": 3 },
  "created_at": "2026-05-09T00:00:01Z"
}
```

`trigger_context` identifies the scheduled time, and `created_at` dates the record. `session_id` is `null` because session creation was rejected. The `error` pairs a `type` with a readable `message`; here, `environment_archived_error` shows that the cleanup archived the environment. `agent` gives the agent's `id` and `version`.